Anyone starting a new Claude skill needs a `SKILL.md` file, since each skill in Anthropic's anthropics/skills GitHub repository is a self-contained folder with one. A minimal layout has two frontmatter fields, `name` and `description`, written in YAML between a pair of `---` lines, and then a Markdown body for the skill's instructions.

```markdown
---
name: template-skill
description: Replace with description of the skill and when Claude should use it.
---

# Insert instructions below
```

That skeleton, whose body is just the placeholder heading "# Insert instructions below", is the starter template kept in the repository at `template/SKILL.md`.